**In my Python code for Claude Managed Agents I send the user message and then open the event stream. I figured the stream would replay everything from the start, but early events are missing. Why?**

The stream only delivers events that occur after it opens, so anything emitted between your send and the stream opening doesn't arrive on it. Reverse the order. The stream-first pattern opens the stream and sends the message while it is live:

```python
with client.beta.sessions.events.stream(
    session_id=session.id,
) as stream:
    client.beta.sessions.events.send(
        session_id=session.id,
        events=[{"type": "user.message",
                 "content": [{"type": "text", "text": "Review the auth module"}]}],
    )
    for event in stream:
        ...  # process events
```

Placing the `send` call inside the `with` block ensures the stream is already open when the message goes out.